**Is lazy authentication something every MCP connector for Claude should use? And does it rely on some Claude-only login protocol?**

Lazy authentication fits MCP servers on which some tools work without knowing who the user is. A store is a good illustration: anyone can browse the product catalog anonymously, but an order history belongs to one person and can't be shown without their identity. With lazy authentication, Claude uses the catalog tools immediately and asks for OAuth sign-in only when it reaches something like the order history.

As for the protocol, the challenge your server sends to make Claude display its sign-in prompt follows the MCP authorization specification, so that specification defines what you implement.